Draup for Sales, a Claude marketplace plugin offering account intelligence to business-to-business sellers, surfaces what it calls signals. In Draup's listing, signals are news and events about an account, the company being researched. The examples given are launches, partnerships, acquisitions, investments and leadership changes. A seller obtains them by asking the AI assistant about the account.